**Q: I heard the IDC study on Claude Code only measured hours saved and said nothing about shipping or ramp-up. True?**

That is mistaken. The IDC Business Value Solution Brief for Claude Code, an Anthropic-sponsored study of four U.S. organizations, also covered software delivery and onboarding. On delivery, it reported faster feature development and an increase in releases per application per year. On ramp-up, it reported that onboarding to legacy or unfamiliar code became faster, with fewer escalations. Software delivery speed was one of the three impacts the study estimated, along with developer time savings and code modernization. Anthropic shared these results on December 3, 2026.